# Inputs that stop Claude Code before it starts working

Someone scripting Claude Code will meet a family of failures in which `claude` rejects an input up front. Three inputs are involved: a schema, a settings file, and the user's configuration file.

**The schema.** In non-interactive mode, `--json-schema` takes a JSON Schema, which is examined in stages. Text that can't be parsed produces `Error: --json-schema is not valid JSON`. Parseable JSON of the wrong kind, meaning anything other than an object, produces `Error: --json-schema must be a JSON object`. Only then is the schema compiled. A compilation failure ends the run with exit code 1 in place of the prompt and prints `Error: --json-schema is not a valid JSON Schema:` plus the validator's diagnostic, which points to the keyword or location to fix before rerunning.

**The settings file.** The `--settings` flag expects a regular JSON file under 2 MiB. Anything larger than that limit isn't loaded, and `claude` exits with code 1 at startup:

```text
Error: Settings file exceeds the 2MiB limit: /path/to/settings.json
```

The limit arrived in v2.1.214; earlier versions read the file unchecked, so a multi-gigabyte file or `/dev/zero` grew memory without bound. Paths that aren't regular files are refused in the same manner. A device, FIFO, or socket yields `Error: Cannot use settings file (Not a regular file (device, FIFO, or socket))` and the path, while a directory yields an `EISDIR` reason.

**The configuration file.** An unparseable `~/.claude.json` is reported as `Configuration error in` its path, and by default `claude -p` exits with code 1. This case has an opt-in recovery on v2.1.348 or later: with `CLAUDE_CODE_RESTORE_CONFIG_FROM_BACKUP` set, `claude -p` can restore a backup and continue.